Suppose a Claude API message thread (beta) was created with `claude-opus-5-6`, and a later continue request specifies another `model` or a different `thinking` value. Both are fixed fields, which have to keep their create-request values on every turn. The API rejects that continue request with HTTP 400 and lists the differing fields in the error message. The code on this error is `thread_fingerprint_mismatch`.